A tool for fantasy novelists checks a whole book series for continuity errors. Its developer uses an old rule of thumb, about 750,000 words per million tokens, and expects a 700,000-word saga to fit in one request to Claude Opus 5.6.

That rule describes Claude models released before the current tokenizer, the component that turns text into tokens. The current tokenizer was introduced with Claude Opus 4.7, and on it 1M tokens is roughly 555k words, or about 2.5M Unicode characters. Earlier models fit about 750k words in the same 1M tokens.

Claude Opus 5.6 has a 1M-token context window, so a 700,000-word series exceeds the estimate and has to be split, for example by volume. The tool's size check should use roughly 555k words or 2.5M characters as the capacity, and keep some of it free for instructions.